A denial in Inference hooks happens when a Claude Enterprise organization's AI security server, the HTTPS service that judges governed requests, answers with `deny`. The model never receives the request, and the organization's Activity Feed records the denial. A denial doesn't erase the message, though. The Claude product in use keeps it under that product's own data retention rules, so a blocked message on claude.ai is still part of the conversation afterward.